Checking which of an organization's Claude surveys are Live, which are Scheduled, and which are Closed takes one look at a single list. The same list gives the audience, date window, number of responses, and response rate for each one. It is the Surveys table, found under Analytics > Surveys. The surveys feature, which asks users in-product questions about their Claude usage, is in beta on Enterprise plans.